**`auth.claude.com` rejects my pushed authorization request with `invalid_scope`. Nothing is misspelled. Where do I look?**

Start with the combination of scopes. In Linked billing (beta, part of Claude Platform OAuth), the deprecated scope `org:billing_attribution` must be sent alone. Each of these gets `invalid_scope`:

```
org:billing_attribution billing:attribution
org:billing_attribution offline_access
```

Send `org:billing_attribution` by itself, or drop it and ask for `billing:attribution offline_access` if your goal is to give the customer their own tokens. Two other causes produce the same error. The request may ask for a scope that the app doesn't have. Or it may have been sent in the few minutes after you changed the app's scopes, before the change reached `auth.claude.com`; in that case, wait and send it again.